A single wrong letter case can silence an event listener in the Zoom Meeting SDK Web. Writing `'OnUserJoin'` with a capital O fails, and so does the hyphenated `'on-user-join'`; only `'onUserJoin'` is accepted. The Zoom plugin's common-issues guide (anthropics/knowledge-work-plugins) lists a wrong event name among the reasons callbacks never fire, because names given to `ZoomMtg.inMeetingServiceListener` are matched case-sensitively.

```javascript
ZoomMtg.inMeetingServiceListener('onUserJoin', callback);
```